Claude Tag, which adds Claude to Slack channels, received a context update on August 13, 2026 that Anthropic said came at no additional cost at the time of the announcement. Anthropic acknowledged that holding more context does increase Claude Tag's usage. It stated, however, that the additional context Claude Tag holds does not count toward usage or spend limits on any plan.